Priya runs digital onboarding at a credit union and wants support staff to look at a member's screen during a long application. Some answers should never reach the staff member's eyes, while others could be shown if the member agrees.

The Form Completion Assistant use case in the partner-built Zoom plugin, part of Anthropic's knowledge-work-plugins GitHub repository, calls its approach progressive privacy masking. It applies to form assistance with the Zoom Cobrowse SDK, in which a support agent views the customer's form in real time. Fields are masked by sensitivity level, in two tiers. Tier 1 covers SSNs, passwords and credit cards, which are fully masked and never visible to the agent. Tier 2 covers bank account numbers and tax IDs, which are masked by default and can be unmasked with consent. Priya sorts each field on her form into one tier, or leaves it visible.